Marisol, a front-end developer, asked Claude Code to click through her shop's delete-account flow in Chrome. Halfway through, Claude's clicks stopped having any effect, and a small "Are you sure?" box sat on top of the page.

Claude Code's Chrome integration, which drives the browser through the Claude in Chrome extension, can be stalled by a JavaScript dialog. When browser commands stop working, Marisol should try three fixes in order:

1. In Chrome, dismiss any alert, confirm or prompt dialog blocking the page, then tell Claude to continue.
2. If commands still fail, ask Claude to create a new tab and try again.
3. As a last step, restart the extension by disabling and re-enabling it in `chrome://extensions`.

In her case, closing the confirm box and telling Claude to continue is the place to start.